**Q: Walk me through what Claude's fallback middleware does after a refusal. What gets resent, and do I pay to cache my prompt twice?**

When a model refuses, the client-side fallback middleware (beta, in the Claude SDKs) sends your original request to the next model on your list. If that model declines as well, it moves to the one after, and it stops when a model answers or the list ends. In the latter case you get the last refusal back. On caching, the middleware redeems fallback credit for you, and that credit is what keeps a cached conversation from being billed as a second cache write. The retry isn't free, though: each one is a separate request charged at the fallback model's prices.